Claude for PowerPoint, the add-in that brings Claude into PowerPoint on Pro, Max, Team, and Enterprise plans, can create new presentation content in two ways. It builds decks from scratch, generating a full deck structure from a natural language description of what you want. It also builds new slides using a client or corporate template that you already have, so additions follow that template.